**Does hiding or summarizing thinking shrink the Claude API output count?**

*I assumed that whatever thinking text I receive is what gets counted, so I left it hidden to keep the numbers low. The output count is still well above my answer's length.*

That assumption is mistaken. Output tokens on the Claude API count the full thinking, while the response shows you either a summary of that thinking or nothing. The count can therefore be higher than all the text you can see, whether the thinking field holds a summary or is empty.

To split the total, read this field in the response:

```text
usage.output_tokens_details.thinking_tokens
```

It reports the share of output that went to thinking. If that share is larger than the task needed, lower effort and compare the number before and after.